**Q: Steps to wipe a file from every version of a plugin we uploaded to our Claude organization?**

If the file held a password or key, change that first, because people may already have a copy. Then, in **Organization settings** of your Team or Enterprise organization:

1. On the **Inventory** tab of **Plugins & skills**, or the **Plugins** page, delete the plugin from the menu at the end of its row.
2. Upload the fixed plugin.
3. Set its availability again, including any group settings.

Until you finish step 3, the plugin uses its marketplace's **Default access**. If its folder is or was inside another plugin's folder, replace that outer plugin afterward too, since the outer plugin's versions include the inner one's files.